**Why plain-text helpers fall short once tools are added**

Adding tools to a Claude API application changes what a message looks like. Instead of a single piece of text, a message may contain several blocks, including tool use requests from Claude and tool results from the server. Code that stores only plain text cannot handle these properly, so it should be refactored before the tool loop is written. The refactor targets the message helpers, for example `add_user_message` and `add_assistant_message`, so that each can take a string, a block list, or a whole message object.